**`bundle_id` in Get Bundle Target**

`bundle_id` is a path parameter of Get Bundle Target, the beta Claude Tag endpoint of the Claude API that fetches one Bundle Target (a Bundle attached to a Slack channel or workspace). Its type is string, and it holds the Bundle's identifier, which starts with `capp_`. It fills the segment after `bundles/`:

```
GET /v1/organizations/claude_tag/bundles/{bundle_id}/targets/{target_id}
```